# Code review: direct registration for orchestrated Claude Code runners on Kubernetes

**Change under review.** Self-hosted runners currently register through the self-hosted Agent Proxy. The change makes them register directly with Anthropic by adding one line to the `spawn-runner` hook, the orchestrator hook that starts runners:

```bash
export SELF_HOSTED_RUNNER_NO_AGENT_PROXY_SESSION_TOKENS=1
```

The description adds that the orchestrator runs in the runners' namespace, and that the rollback is to delete the line.

**Comment 1: the orchestrator needs its own setting.** The variable name and value are right, and the hook has to set the variable on each runner it starts. The orchestrator must also be given the `--no-agent-proxy-session-tokens` flag.

**Comment 2: network access comes first.** Reopen the runners' direct access to the Anthropic API before applying either setting. Under the runner egress rule, that means allowing the Anthropic API's inbound addresses on 443, with a hosts entry for `api.anthropic.com`. Because this is Kubernetes, apply the `claude-runner-direct-api` policy and put its `direct-api` label on these runners. Sessions can reach the API without the proxy while this access is open.

**Comment 3: move the orchestrator.** The orchestrator and the `spawn-runner` hook skip the Agent Proxy and need direct access to the Anthropic API. They belong in a namespace without runners, outside what the egress rule selects. Outside Kubernetes, the equivalent is a machine without sessions.

**Comment 4: the rollback is incomplete.** Returning to registration through the proxy means removing the flag and variable that were set and then replacing the runner. An old runner holds on to its tokens that also work without the proxy until it exits.